# How to File a Bug Report for Claude Cookbooks

Claude Cookbooks is Anthropic's GitHub repository of code and guides for building with Claude (`anthropics/claude-cookbooks`). Its rules for issues are in the Issue & Contribution Guidelines, stored at `.github/ISSUE_GUIDELINES.md`. These steps follow that file.

**Step 1: Do the three preliminary checks.** Search the existing issues, since your bug may already be reported. Check the Claude Documentation at docs.claude.com, which answers many questions. Review CONTRIBUTING.md for development setup and contribution guidelines.

**Step 2: Confirm that the problem is a bug.** The guidelines list four uses for bug reports:

- broken links or missing files
- code that doesn't execute properly
- incorrect or outdated information
- missing dependencies or setup issues

**Step 3: Write the report.** Name the specific file or notebook affected. List the steps that reproduce the issue. State the behavior you expected and the behavior you actually saw. Finish with your environment, meaning your Python version and operating system.

**Step 4: Wait for triage.** Triage is the labeling and categorizing of an issue, and the maintainers say they aim to do it for bug reports within a few days. Other submissions run on different schedules. Proposals for new cookbooks are reviewed periodically, and complex proposals may take longer. The review process for pull requests (PRs) is described in CONTRIBUTING.md. If what you have turns out to be a question, the guidelines suggest considering Discord for faster community responses.